Graduate students in a physics department can see "Simulation node" in their Claude Desktop environment picker, yet the app won't connect when they choose it. The department's technician, Kwame, added the entry yesterday and assumed that listing a machine was enough.

Listing a machine and allowing it are separate steps in Claude Desktop. The `sshConfigs` key adds named SSH connections to the picker, but it doesn't turn SSH remote sessions on. Allowed hosts come from `sshHostAllowlist`. When a connection's resolved hostname matches no `sshHostAllowlist` entry, the connection still appears, and Claude Desktop refuses to connect to it.

Kwame should confirm that SSH remote sessions are turned on, then compare the node's resolved hostname with the allowlist and add an entry that matches. For example, `"sshHostAllowlist": ["*.dev.example.com"]` allows a connection whose `sshHost` is `build01.dev.example.com`.